**MCP client**

An MCP client is the component in the Model Context Protocol (MCP) that acts as the communication bridge between your application's server and MCP servers. An MCP server provides tools, and the MCP client is the access point through which your server reaches all of them. When the application needs external functionality, such as fetching a user's repositories through an MCP server for GitHub, the client takes care of the message passing and the protocol details.